Game developers at a studio use Claude Desktop on third-party (3P) with WSL and with Linux machines over SSH. Their administrator put `DISABLE_AUTOUPDATER` in each laptop's managed settings, but plugins installed on the remote hosts keep changing.

In Claude Desktop 20.3155.0 or later, or 19.39161.0 or later with the Enterprise Admin Console, Claude Code also updates plugins that are installed on a Linux or macOS SSH host, or in WSL. Their hooks update with them, and the user isn't asked. `DISABLE_AUTOUPDATER` in a device's managed settings doesn't stop these updates.

The three Claude Desktop keys that stop updates in local Code sessions work for SSH hosts and WSL too: `disableAutoUpdates` set to `true`, `disableNonessentialTelemetry` set to `true`, or `userPluginMarketplacesEnabled` set to `false`. They also stop, respectively, the app's updates, product analytics and nonessential requests, or unprovisioned marketplaces.